Does hosting the execution environment yourself make an agent HIPAA eligible? For Claude Managed Agents the answer is no. The ineligibility is attached to every Managed Agents sub-feature, so it follows a session whether tool calls run in Anthropic's cloud sandboxes or on hosts you control. The second arrangement is called a self-hosted sandbox, a beta feature in which Anthropic continues to run the agent while your worker process executes the tools.